**Q: STEP file only, no drawing. What does rfq-to-quote build?**

It generates nothing: no sketch, no extrude, no change to the customer's geometry. Claude for Manufacturing's rfq-to-quote skill calls this Path C1, for a STEP or other 3D file. A line that also has a drawing is C2, because the drawing is the geometry.

With Fusion, Claude imports the STEP into a new document, with integrity checks before and after, and reads bodies, bounding box, volume and faces read-only. Recognised holes, pockets and faces are readings for the estimator to confirm at Gate 3. Every datum is `inferred`, since a STEP file identifies none. The estimate carries `origin: customer_step` and `cad_backend: fusion`. STEP import through the connector is unverified.